**How do I find out why Claude stopped writing? (Python)**

*My reply just ends. Is there a field that says why?*

Yes. In the Anthropic Python SDK, the message object that `client.messages.create(...)` returns has a `stop_reason` attribute, which records why Claude stopped sampling, meaning why it stopped generating text. Print it after the call:

```python
import anthropic

# Reads ANTHROPIC_API_KEY from the environment
client = anthropic.Anthropic()

message = client.messages.create(
    model="claude-haiku-4-5",
    max_tokens=4096,
    messages=[{"role": "user", "content": "Please write five stories."}],
)
print(message.stop_reason)
```

If the printed value is `max_tokens`, Claude ran into the limit that the request set, and the text may end partway through. The example uses `claude-haiku-4-5`, which is a legacy model.